# Four mistaken beliefs about testing a Claude Enterprise MCP tunnel

These corrections apply to an MCP tunnel whose stack runs on Docker Compose. The test is a tool call that an organization member makes through the tunnel's connector in claude.ai. The evidence is a `request completed` line in the log of `mcp-proxy`, the stack's proxy, where `status` holds the MCP server's response.

**"Every `401` is a fault."** Timing decides it. A `401` logged before the member has signed in to the connector is normal. For the tool call itself, only `200` and `202` pass, so a `401` on that call means you must find where the request failed.

**"An empty result means nothing went wrong."** A missing line is not a pass. When the log has no `request completed` entry for the call, respond as you would to an unexpected status and trace where the request failed.

**"One good call covers the whole tunnel."** That can be false when the tunnel runs on several hosts or clusters. Suppose hosts A and B both serve the tunnel, and only A logs the call. Read the log on both, and have the member call the tool again until B has a new line too. The exception is a procedure that names the install to test, in which case you test that install.

**"Cleanup is the step after a passing test."** For this deployment, cleaning up means removing the tunnel. Do that only when you no longer need the tunnel. A tunnel that just passed its test and is about to be used stays in place.